**Q: Say I type "a 30-second ad for our running shoes, energetic, for Instagram" into Runway Agent. What happens next?**

Claude, the agent's reasoning layer, first asks questions and suggests directions if anything in the brief is unclear. Next it selects a skill, meaning a set of best practices and a quality bar written by Runway's Technical Artists. For a shoe ad that skill is "product hero," and it shapes the structure, shots and pacing. You see the plan before production starts. The skill then tells Claude which of the 60+ media models and which prompting approaches work best for each shot. Claude checks the results against the skill's quality bar and regenerates anything that falls short.